# Stale Engagement Data in the lead-triage Skill

The lead-triage skill belongs to Anthropic's Small Business plugin, which lives in the anthropics/knowledge-work-plugins repository on GitHub. The skill scores a business owner's sales leads and produces a ranked list of whom to call. Its reference file, `small-business/skills/lead-triage/reference/gotchas.md`, describes four pitfalls: ambiguous "pipeline" requests, stale engagement data inflating scores, existing customers appearing in the lead list, and calendar slots proposed over existing events.

The second pitfall comes from how one field counts. `hs_email_open` records a contact's email opens cumulatively, so opens from a campaign a year old still add to the total. A cold lead can therefore look hot, with an engagement score it has not recently earned. The gotchas file illustrates the failure with this case:

```
Lead has 20 opens (all 11 months ago). Scores 25/25 on engagement.
Appears as #1. Owner calls; lead has no memory of the brand.
```

The remedy in the skill is a time limit. Claude is told to cap engagement signals at 30 days. When every signal for a lead is older than 30 days, the engagement score becomes 0, and the talking point for that lead carries this note, with the date of the last signal filled in:

```
"Engagement signals are stale (last: [date]) — approach as cold outreach."
```

Under this rule, the lead with 20 opens from 11 months ago would score 0 on engagement, not 25/25, and the owner would be told to treat the call as cold outreach.